**Honestly, I can open Slack, HubSpot and my books myself. What does business-pulse add beyond listing what each tool says?**

It links signals across tools. The business-pulse skill in Anthropic's small-business plugin treats cross-connector synthesis, which means connecting data pulled from different tools, as the thing that makes its one-page brief more useful than checking each tool separately. In the skill's words, synthesis is "where this skill earns its keep." The example it gives involves Slack and HubSpot: if a Slack message connects to a stalled HubSpot deal, Claude surfaces that link under #1 Priority, the part of the brief that holds the single most important thing to act on today.